**When deleting a Claude Code background session again discards nothing**

Deleting a second time is no way out for one kind of kept background session in Claude Code: the worktree and its unpushed commits stay in place. The fix is to push the commits and then retry the deletion. You can recognize the situation from the refusal text, which says that the worktree is also recorded by another finished session.